Inside a paging loop at a craft-supplies wholesaler, the request URL is rebuilt from scratch for every page, so "four hours ago" drifts by a few seconds each time, and the follow-up pages omit the sort setting.

Both habits break the rule for paging through Security posture activities in the Claude Platform Compliance API Activity Feed: one run uses one query. The value of `created_at.gte` is worked out at the start of the run, in UTC, and is URL-encoded. The filters and `order` are sent unchanged with every page, and only the cursor is added:

```text
first page:  GET /v1/compliance/activities?{query}
later pages: GET /v1/compliance/activities?{query}&after_id={cursor}
```

Here `{query}` holds `activity_types[]=org_security_control_attestation_updated`, `created_at.gte`, `order=asc` and `limit=5000`, and `{cursor}` is the `last_id` of the page before. With `order=asc`, that request returns the next page of newer activities.